**Where a hard limit on tool actions belongs**

To be certain that an agent on the Claude API makes no edits while read-only mode is active, apply the restriction in the code that executes its tool calls. Telling Claude about the mode is a separate step and offers no such certainty. The mechanism for telling it mid-conversation, on a Claude model that accepts system messages, is a `role: "system"` message, and Claude isn't guaranteed to obey the instruction inside one. The message communicates the limit, while the tool-running code is what applies it.